`pdfimages`, a command-line tool from poppler-utils, is listed first among the ways to extract figures and images from a PDF in the pdf skill's REFERENCE.md, found in Anthropic's anthropics/skills repository. The reference labels this method the fastest. Run with the `-all` flag on `document.pdf` and with `images/img` as the output argument, it extracts all images at their original quality.

```bash
# Extract all images with original quality
pdfimages -all document.pdf images/img
```